**Q: I'm new to this. Someone in our organization asked for a higher spend limit, and I'd like to say yes from the terminal. What command do I run?**

Call the Claude API's beta Approve Spend Limit Increase Request endpoint with curl. Put the pending request's ID in `SPEND_LIMIT_INCREASE_REQUEST_ID` and your key in `ANTHROPIC_API_KEY`:

```bash
curl https://api.anthropic.com/v1/organizations/spend_limit_increase_requests/$SPEND_LIMIT_INCREASE_REQUEST_ID/approve \
    -H 'Content-Type: application/json' \
    -H 'anthropic-version: 2026-10-21' \
    -H "Authorization: Bearer $ANTHROPIC_API_KEY" \
    -d '{
          "amount": "50000",
          "period": "monthly"
        }'
```

This POST writes a monthly per-user limit of `"50000"` minor currency units ($500.00 in USD) for the requester and moves the request to `approved`. Anthropic emails the requester unless you set `suppress_notification` in the body.